After every order lookup, a furniture store's support bot pastes the order details again into the customer's next message. Its developer added this step out of fear that Claude Haiku 4.5 throws away the lookup along with its old reasoning.

The lookup isn't thrown away. Claude Haiku 4.5 strips earlier thinking blocks, the reasoning it writes before acting or answering, when a user message that isn't a tool result comes in, and it strips nothing else. The request that the Claude API processes still contains the customer's messages, the `tool_use` that asked for the order, the `tool_result` with its details, the assistant's text and the cache breakpoints. The pasted copy repeats what is already in the context.

One cost remains: the prompt cache misses from the first removed block. On platforms that still serve them, Claude Sonnet 4.5, Claude Opus 4.1, Claude Opus 4 and Claude Sonnet 4 follow the same default.